# Recipe: answering computer use calls from Claude in your own code

**Goal.** Return valid results when Claude calls a member of the computer use toolset, meaning one of its individual tools such as `screenshot`, through the Claude API.

**1. Route on two fields.** A member's `tool_use` block has `toolset_name` set to `"computer"` alongside its `name`. Browser use members, such as `navigate`, use `"browser"`. Match on both values.

**2. Echo the toolset.** Copy `toolset_name` into the `tool_result`. A member result without it is rejected.

**3. Use only permitted content.** Custom tools may return a string or `text`, `image`, `document` and `search_result` blocks. Member results are limited to `text` and `image`; browser use can add one `browser_state` block.

```json
{
  "type": "tool_result",
  "tool_use_id": "toolu_01",
  "toolset_name": "computer",
  "content": [
    {
      "type": "image",
      "source": { "type": "base64", "media_type": "image/jpeg", "data": "/9j/4AAQSkZJRg..." }
    }
  ]
}
```

**4. Report failures instead of skipping them.** Each `tool_use` block needs a `tool_result` in your `user` message. If the capture fails or the call was invalid, send the block anyway with `"is_error": true`.

**5. Leave outside content where it landed.** A screen may display a webpage, an inbound email, a user's upload or a third-party API's output. An attacker able to shape that material could embed instructions meant to redirect Claude, which is indirect prompt injection. Consider it untrusted, keep it within the `tool_result`, and do not copy it into the `system` prompt or a plain user `text` block.